An analyst named Yusuf has just generated a key in the AWS Console and wants to see, on his own laptop, whether the Claude desktop app can reach his team's workspace.

In Claude Desktop on 3P (Claude Desktop set up with a third-party inference provider), connecting to Claude Platform on AWS with a key works like this:

1. Open **Developer > Configure Third-Party Inference…**.
2. Under **Connection**, choose **Claude Platform on AWS** as the **Inference provider**.
3. For **Credential kind**, pick **Static API key**, or **Helper script** if a script on the device prints the key, and complete the connection fields.
4. Click **Test connection**. On success, the app reports the number of models it found.
5. Click **Apply Changes**, then **Save & Restart**.

The laptop needs Claude Desktop 19.9903.0 or later. If Yusuf later exports a **Static API key** configuration, the file contains the key in plain text.